Anyone who has written a crontab line already knows the timing syntax for recurring agents in Claude Managed Agents (beta header `managed-agents-2026-04-01`). Five POSIX cron fields are used: minute, hour, day of month, month and day of week. That string goes in a scheduled deployment's `schedule.expression`. The zone in which it is read is given by IANA name, and it belongs in `schedule.timezone`.

```json
"schedule": {
  "type": "cron",
  "expression": "0 20 * * *",
  "timezone": "America/Los_Angeles"
}
```